A freelance photographer published a portfolio site a week ago with the Spacefast plugin for Claude. Since then he has collected a list of worries. The opening text reads stiffly, a client should see a redesign before it is final, the address should be his own, and he fears a bad edit will spoil a version he liked.

Spacefast's listing in the Claude marketplace says published work can keep being improved through chat, and it names the changes available. He can change the content or the design, which handles the opening text. He can share a preview with the client and choose who can open the site. He can connect his own domain for the address. If an edit turns out badly, he can restore an earlier version. Each of these is requested in the chat.